Claude Opus 4 and Claude Sonnet 4 are retired, except on Claude Models on Google Cloud (Google managed). Claude Opus 4.1 is also retired, with two exceptions: that same Google Cloud offering and Bedrock. All three models have identical counts for the tool use system prompt, which is added automatically when a request provides at least one tool: 313 tokens with `tool_choice` set to `auto` or `none`, and 315 tokens with `any` or `tool`.